**Which login to have ready**

It is the evening before a hackathon, and Kenji, a computer science student, is listing what his team needs for a demo built on Airwallex. They plan to work with Claude, and he wants to know which credentials to prepare so that nobody is stuck in the morning.

He needs Airwallex sandbox credentials. The Claude marketplace listing for Airwallex Developer, a Model Context Protocol (MCP) server for integrating with the Airwallex Platform using Claude, says: "Use your sandbox credentials to get started!" This fits what the server offers, since sandbox testing tools are among the things that it brings to Claude, together with Airwallex documentation and API references.

Kenji's checklist has two items: have the sandbox credentials at hand, and select "Add to Claude" on the Airwallex Developer listing.